A board-game rules explainer is tested by a script that a dozen volunteers run on their own machines. Some have an API key, a token or a custom endpoint exported in their shells, and the script's author has been clearing those variables by hand before each `ant` command.

With the latest version of the `ant` CLI, the `--profile` flag makes that cleanup unnecessary. A profile is a named configuration file, and API requests that use one passed with `--profile` ignore `ANTHROPIC_API_KEY`, `ANTHROPIC_AUTH_TOKEN` and `ANTHROPIC_BASE_URL`.

The flag does not follow the Anthropic SDK's credential precedence order. In that order, `ANTHROPIC_API_KEY` and `ANTHROPIC_AUTH_TOKEN` rank above the `ANTHROPIC_PROFILE` variable, so naming a profile through the environment would lose to a volunteer's exported key. The author should pass `--profile` on each command and ask volunteers to keep `ant` updated to the latest version.